By Friday, a retro needs the week's briefing, agendas and personal prep notes in one location. Claude Cowork users get this by giving Claude a dated working folder at the start, so its output and their own notes pile up side by side as the days pass. The naming pattern is Week-of-<date>, and a folder such as `Week-of-2026-04-27` under `Planning` shows how it looks in practice.